**Tools that need a person, in Claude scheduled tasks**

A connector, which links Claude to an outside app, can mark one of its tools as needing a person. Claude scheduled tasks go on without any tool marked this way: the run continues, and that tool is left out. The October 22 changelog reported this behavior. Scheduled tasks, which run recurring work on a schedule or on demand, come with the paid Claude plans (Pro, Max, Ultra, Team, and Enterprise), so check a task's connector tools before depending on them in a scheduled run.